**Q: I see both `s3_object` and `s3_mount` among the resources of a Managed Agents session on Amazon Bedrock. Aren't they two names for the same thing?**

They are different resource types. An `s3_mount` resource mounts an S3 folder into the session's sandbox. An `s3_object` resource (`BetaManagedAgentsS3ObjectResource`) is one S3 object that is copied into the sandbox as a file.

In the beta session response, an `s3_object` entry's `mount_path` is the full path of the copied file, despite the word "mount" in the name. Its `s3_uri` is the S3 object with the `{session_id}` template filled in. The entry also returns `id`, `region`, `created_at`, `updated_at`, `description` (what the file holds) and `instructions` (how the agent should use the file). The last two are null if unset.